The `availableModels` list in Claude Code server-managed settings restricts which models users can select, and its effect on Cowork, the agentic-work tab in the Claude Desktop app, depends on the plan. On Team plans, claude.ai applies a non-empty list to Cowork. On Enterprise plans, claude.ai stopped applying the list on November 30, 2026, both to Cowork sessions and to conversations in the new unified Claude experience. Claude Code outside Cowork still follows the list.